Visitors to a museum chat with a guide agent that should read exhibit pages but has no use for the gift shop pages on the same website. The developer, working in Claude Managed Agents, drafts `museum.example/exhibits` as the one place the agent may open.

Limiting the pages an agent fetches is done with `allowed_domains` on the `web_fetch` entry of the agent toolset, but her draft value is not permitted. In Managed Agents, a domain listed for `web_fetch` cannot include a path, and `/exhibits` is a path. She lists the host alone:

```json
"allowed_domains": ["museum.example"]
```

The same rule covers `blocked_domains`, so `museum.example/shop` cannot be listed there for `web_fetch` either. This path restriction is one of the ways Managed Agents differs from the Messages API. Web domain restrictions in Managed Agents are in Beta and require the `managed-agents-2026-04-01` header.